**Error handling in `calculate`**

The `calculate` function in the Python Claude Cookbook recipe "Using a calculator tool with Claude" (April 3, 2024) does not raise on five exception types: `SyntaxError`, `ZeroDivisionError`, `NameError`, `TypeError` and `OverflowError`. It catches them and returns the string "Error: Invalid expression". Because the function's return value is what the application sends back to Claude, this message becomes the tool result. The `eval` call is for demonstration only; production code should use `ast.literal_eval` or a math parser.

```python
try:
    result = eval(expression)
    return str(result)
except (SyntaxError, ZeroDivisionError, NameError, TypeError, OverflowError):
    return "Error: Invalid expression"
```